With both of Claude Cowork's browser options enabled in a Team or Enterprise organization, the choice between them belongs to the individual user. The starting point depends on what the person has: an existing Claude in Chrome user stays with the extension, while someone without it gets the built-in browser in the Claude Desktop app. To pick the one Claude uses for web tasks, the user opens Settings > Cowork and sets the Preferred browser toggle.